Two maintainers of an open-source weather-station project, one writing Java and one writing Rust, compare notes on enabling a pair of experimental Claude features. Both first tried to access the entry point as a field, the way Python does.

In the Claude Java and Rust SDKs the beta namespace is a method call, `client.beta()`, with parentheses. The methods for naming betas then diverge. Java calls `.addBeta()` once per name and chains the calls:

```java
.addBeta("feature1").addBeta("feature2")
```

Rust adds a single name with `.add_beta()`, or supplies several at once:

```rust
.betas(["feature1", "feature2"])
```

The placeholders must be swapped for the exact names that each feature's documentation states. Either SDK sends the resulting `anthropic-beta` header on its own. Since betas are experimental, they may have different rate limits or pricing, and breaking changes can arrive with notice.